**Q: One of our legacy servers still runs Python 3.7. Can it take recent releases of the Anthropic Python SDK?**

Not as a supported setup. Version 0.39.0 of the Anthropic Python SDK, released on 2024-11-04, dropped support for Python 3.7, so that interpreter has to be upgraded before the server moves to 0.39.0 or anything later. Plan for one more change when crossing that version: 0.39.0 also removed the legacy `client.count_tokens()` and `client.get_tokenizer()` methods as a breaking change, replacing them at the time with `client.beta.messages.count_tokens()`. Check the server's code for those two calls during the same migration.